**On which platform is a structured outputs mismatch an error?**

One platform answers a Claude structured outputs mismatch with a 400, or, when streaming, finishes with an error that may leave the cause unstated. For JSON outputs the 400 message includes the words "the response could not be completed to match the schema." That platform is Amazon Bedrock, and the condition corresponds to the `schema_enforcement_failed` stop reason of models later than Claude 5.5.